A graduate student opens an interactive data dashboard and immediately asks Claude, in the panel beside the page, to summarize the charts. Claude replies that it can't see the page's content, although the student is looking right at it.

Claude in Chrome, the browser extension for paid Claude plans, has a short checklist for this symptom. The student should refresh the page and make sure that the extension is enabled. Next comes site permission: Claude needs to have been granted permission for the site that is currently open, so that is worth checking. Timing can also be the cause. Some sites that rely heavily on JavaScript take a moment to load fully, so waiting briefly before asking again may be all that a dashboard like this one needs.